The slogan tool of a small sign-printing business caps how much Claude writes, stops output at a chosen marker, and has a preview mode that shows text as it arrives. All three behaviors were set on `client.completions.create()`, the Text Completions method that 1.x of the `anthropic` Python SDK removes.

On the Messages API, each setting has a clear counterpart. The length cap `max_tokens_to_sample=` is renamed `max_tokens=`. The marker list `stop_sequences=` keeps its name and carries over untouched:

```python
message = client.messages.create(
    model="claude-opus-5-6",
    max_tokens=256,
    stop_sequences=["END"],
    messages=[{"role": "user", "content": "Write a slogan for a bakery sign, then write END."}],
)
```

For the preview mode, the completion that passed `stream=True` becomes a call to `client.messages.stream(...)`, and the incoming text is read from its `text_stream`.